**Q: Can Claude say why a post was flagged, or is it just yes/no?**

Claude can explain itself. When you use it for content moderation, it can generate detailed, coherent justifications for the decisions it makes about user-generated content. That's useful whenever you want to give users or regulators a clear account of the reasoning behind a ruling, such as telling the author of a flagged comment what the problem was. This transparency is important for two things: building trust and keeping your moderation practices accountable. Needing interpretable reasoning of this kind is one of the key indicators that an LLM such as Claude is a better choice than a traditional ML or rules-based approach.